**Q: Two images, same size: one a user uploaded, one my map-rendering tool returned. Why can I get rid of one cleanly and not the other?**

Placement decides it. The map image, if it sits inside the `tool_result` of the tool that generated it, can be cleared by the Claude API's server-side context editing together with old tool results, and no client edit is involved. The upload lives in a plain user turn, and no server-side mechanism prunes an image there. Removing it yourself is a client edit. On models with preserved thinking, such as Claude Mythos 5.1 and Sonnet 5.5+, the API checks `thinking` blocks against the earlier messages as you sent them, so that edit costs the reasoning after it. Put generated or fetched images in their tool's result, and downscale user uploads before first sending them.